To look something up on the web when Claude Code has no web search, give Claude a specific URL to retrieve with the WebFetch tool. That is the alternative on Amazon Bedrock, where web search is unavailable. Bedrock users are also without `/import`, `/design-sync`, Channels, fast mode, server-managed settings, the analytics dashboard, and the deprecated Advisor, which turns off starting in January 2027. Features that need a claude.ai sign-in are out of reach on Bedrock as well.